# Troubleshooting: "Your organization's policy isn't fully applied on this computer"

**Symptom.** A Code session in Claude Desktop shows a message that begins `Your organization's policy isn't fully applied on this computer`. It lists missing limits such as `sandbox.enabled: true`. Some values, including folders, commands, and addresses, are left out of the message, so look them up in your configuration. Only Code sessions show it; the Claude tab displays nothing.

**Cause.** Claude Code on the device applies its own managed settings in place of the policy values that Claude Desktop sent, and those settings lack a limit from your policy.

**More detail.** Read the warning in `main.log` in the logs directory, or in the diagnostic report. It states the affected session types, the missing limits, and the fix.

**Fix.** If the device's Claude Code managed settings come from a `managed-settings.json` file, a configuration profile, a registry policy, or server-managed settings, set `parentSettingsBehavior` to `"merge"` in each one that holds your Claude Code policy:

```json
{
  "parentSettingsBehavior": "merge"
}
```

Claude Code reads this key only from the highest-priority one that the session uses. This fix does not work for a `policyHelper`, whose output Claude Code never merges with Claude Desktop's values.

**Confirm.** Ask the user to start a new session of every type that the `main.log` warning names, then generate a diagnostic report. The fix worked when `managed-config.txt` in the report no longer lists the warning. Neither `main.log` nor your collector shows the recovery.

**If the message appeared mid-session.** After Claude Code answers that it doesn't apply the sent values, Claude Desktop 19.56994.0 or later repeats the check after each turn. A session that showed the message adds "Your organization's policy applies on this computer again." once no limit is missing.